**Worked example: from a typed command to a bundled script**

Consider an agent with Agent Skills support, a permission system that gates file access, and an installed skill named `pdf-processing`. The skill's directory holds `SKILL.md` along with `scripts/extract.py`, `scripts/merge.py` and `references/pdf-spec-summary.md`.

**The user picks the skill.** As the user begins typing a slash command, an autocomplete widget lists the available skills, which is one way to make direct activation discoverable. The user selects `/pdf-processing`. The harness, the agent software surrounding the model, performs the lookup and injects the skill's content. The model has the instructions without having taken any activation step.

**Supporting files load on demand.** Had the model activated the skill through a dedicated tool such as `activate_skill`, that tool could have named the three supporting files in its result. It should not read them eagerly. With a much larger directory, the implementer could cap that list and state that it may be incomplete. When the instructions refer to `scripts/extract.py`, the model loads that one file with its file-read tool and leaves the others unread until they are needed.

**The permission system decides how smooth this is.** If skill directories are allowlisted, the read of `scripts/extract.py` proceeds with no confirmation prompt. If they are not, that read raises a permission dialog, and so does each later reference to a bundled script or reference file. An agent whose permission system gates file access should allowlist skill directories so that skills with resources beyond `SKILL.md` run without these interruptions.